`shownCommand.acceptCommandMatched` is a field in the result of `claude plugin install --json` in Claude Code. It belongs to `shownCommand`, the object describing a marketplace-declared install command that was displayed and not run. A value of `false` means the `sha256` passed with `--accept-command` (Claude Code v2.1.271 or later) doesn't match the command now displayed. Review the displayed command before re-running with its `sha256`.